To say "Hello, Claude" from a PHP application, build an array of messages, each with a `role` and `content`, then choose a model and a `maxTokens` value such as 1024. In the Anthropic PHP SDK, a constant from `Anthropic\Messages\Model` identifies the model. These values go, by name, to the `create` method on the client's `messages` property:

```php
$client = new Client();

$message = $client->messages->create(
    maxTokens: 1024,
    messages: [['role' => 'user', 'content' => 'Hello, Claude']],
    model: \Anthropic\Messages\Model::CLAUDE_OPUS_5_6,
);
```